**Encryption key** doesn't appear among the settings of every Claude workspace. This setting, which belongs to customer-managed encryption keys (CMEK), exists only on a workspace that retains data. If a workspace doesn't retain data, the setting is absent. Selecting **Standard data retention** for that workspace is the step to take first, because it makes the workspace one that retains data.